Someone wiring up web search or web fetch on the Claude API might assume that filtering results with code requires declaring a sandbox tool as well. It doesn't. The API supplies the necessary code execution on its own for that request, and Claude uses that environment to filter search or fetch results ahead of the context window. This behavior is called dynamic filtering, and a developer leaves the code execution tool out of the request as far as filtering is concerned.